**Q: Our monorepo has dozens of packages. Is it too big for Claude Code? Sessions seem to use a lot of tokens on code I never asked about.**

It isn't too big. Claude Code works at any size, whether that means a monorepo with many packages or a single repository with millions of lines. What you're seeing comes from defaults tuned for smaller projects. As a codebase grows, those defaults can fill the context window with instructions and file reads that have nothing to do with your task, which costs tokens and degrades Claude's performance.

The remedy is to scope Claude to the part of the codebase the task touches. Start `claude` from the package's directory when the work stays inside one package, and split instructions into per-directory CLAUDE.md files so only the relevant conventions load.